# Case Study: Adding Bengali, Swahili and Yoruba to a Study Helper on Claude

An education team has built a study helper on Claude Haiku 5.5 and plans to add three languages. All three appear in Anthropic's zero-shot results on Global-MMLU, a multilingual version of the MMLU test set in which each score is a percentage of the same model's English score. They are also the languages with the widest gap to English:

| Model | Bengali | Swahili | Yoruba |
| --- | --- | --- | --- |
| Claude Haiku 5.5 | 95.4% | 94.0% | 87.0% |
| Claude Sonnet 5.6 | 98.0% | 97.7% | 95.0% |
| Claude Opus 5.6 | 98.8% | 98.4% | 97.2% |
| Claude Fable 5.2 | 99.2% | 99.2% | 98.5% |

These scores used adaptive thinking at the `max` effort level, and they compare languages within a model rather than ranking models. Reading the Haiku 5.5 row, the team sees that Yoruba sits furthest from English and gives it the most testing time.

This fits the general pattern: Claude works in most world languages written with standard Unicode characters, is particularly strong in widely spoken ones, and retains meaningful capability where digital resources are scarcer.

A fourth language on the roadmap has no published row. The table covers these three plus English, Spanish, Portuguese (Brazil), Italian, French, Indonesian, German, Arabic, Chinese (Simplified), Korean, Japanese and Hindi. Absence from that list does not mean absence of capability, so the team tests the language directly.

For input, Bengali lessons are submitted in Bengali script rather than transliterated, because native scripts give optimal results. Reviewers check cultural and regional fit along with accuracy, since effective communication often needs more than pure translation.